An open deal that has passed its close date always gets flagged, and so by default does a deal that has gone 7 or more days without activity, though the owner may prefer a 14-day window for the latter. The first case is called a slipped deal and the second a stale deal in the business-pulse skill, part of Anthropic's Small Business plugin.